**Q: We run Claude Desktop on 3P and I enabled Auto mode in the config, yet it's off in Code sessions. I thought the Desktop key was the only switch?**

It isn't the only one. In Claude Desktop on 3P, the `autoModeEnabled` key controls **Auto mode** in Code sessions, and it belongs to the always-applied keys that the app passes directly to the Claude Code process. Most always-applied keys can't be overridden from outside, but this one has an exception: a Claude Code managed-settings file that was deployed separately can also turn the mode off. If `autoModeEnabled` allows Auto mode and users still don't have it, check whether a separately deployed `managed-settings.json` is turning it off on those machines.